A DevOps engineer runs unattended `-p` planning jobs with Claude Code on a cloud provider. She worries that a coming change will make them ask for approvals when nobody is there to answer.

From February 16, 2027, in Claude Code v2.1.348 or later, permission prompts can replace the auto mode classifier's review of shell commands in plan mode for some sessions, including cloud-provider ones. The change doesn't apply when:

* plan mode is entered directly from auto mode
* nothing can answer a permission prompt in a `-p` or Agent SDK run
* the session is a Desktop scheduled task that nobody has joined
* the session is a cloud scheduled task

Her jobs fit the second case, provided nothing in them can answer prompts. These exemptions don't hold if plan mode is entered from `dontAsk` mode, where Claude Code denies the commands that need approval.